Last month Hana, a data engineer, spent an afternoon on a long write-up about how she uses Claude Code on pipeline code. Several teammates bookmarked it, and as far as she can tell none of them tried anything from it.

The Claude Code champion kit, which guides engineers who promote Claude Code inside their team, describes this pattern: a long write-up tends to be saved for later and forgotten, whereas a short post with a screenshot tends to be copied and tried.

The format it recommends is a screenshot with a single line of context, or a brief before-and-after description. Each post should be short enough that someone scrolling past still absorbs the point. Hana can split her write-up into individual tips and post each as one screenshot with one line saying what she asked Claude Code and what it found.